Four requests land on an office manager's desk at a small software firm in one week. A developer wants the database tables drawn out, HR wants a chart of who reports to whom, marketing wants a brainstorm laid out in branches, and an engineer wants the order of messages between two services shown.

The Lucid connector in the Claude marketplace, which lets Claude generate foundational Lucidchart diagrams from a conversation, lists tools named for particular diagram types. Each request lines up with one of the names:

- `lucid_create_erd` for the ERD (entity-relationship diagram) of the tables
- `lucid_create_org_chart` for the reporting lines
- `lucid_create_mind_map` for the branching brainstorm
- `lucid_create_sequence_diagram` for the order of messages

With the connector added to Claude, the office manager can describe each case in conversation and ask for the matching kind of diagram.